**Q: I set `ENABLE_TOOL_SEARCH=true`, but Claude Code on Agent Platform still loads every MCP tool definition upfront. Why is the flag ignored?**

You're likely on an earlier model generation. On Google Cloud's Agent Platform (formerly Vertex AI), Claude Code chooses between MCP (Model Context Protocol) tool search and upfront loading according to the model:

- With Claude Opus 4.5, Sonnet 4.5, Haiku 4.5, and later models, tool search is on by default.
- With earlier models, MCP tool definitions load upfront, because the Agent Platform serving stacks for those models reject the beta header that tool search requires.

`ENABLE_TOOL_SEARCH=true` can't override that second case. To get tool search, use Opus 4.5, Sonnet 4.5, Haiku 4.5, or a later model.